**Is `user_location` a top-level argument of `client.messages.create`? I can't work out where it goes for web search.**

It goes one level down. In the Messages API, the web search tool is a single entry in the `tools` list, identified by a versioned `type` and the name `web_search`. Its settings, including `user_location`, `max_uses` and domain lists, are keys on that same entry.

This Python SDK call declares the tool with one setting attached:

```python
client = anthropic.Anthropic()

response = client.messages.create(
    model="claude-opus-5-6",
    max_tokens=4096,
    messages=[{"role": "user", "content": "What's the weather in NYC?"}],
    tools=[{"type": "web_search_20260318", "name": "web_search", "max_uses": 5}],
)
print(response)
```

With no settings, the entry is just `{"type": "web_search_20260318", "name": "web_search"}`. Add `user_location` or a domain list beside `type` and `name`, in the position that `max_uses` occupies above.